**Q: I just wrote my first custom classifier for Claude Approvals, and honestly I'm nervous about letting it change who has to approve. Can I watch it for a while first? Is that free?**

You can watch it, but you pay for the runs. In the root `.claude/approvals.yml`, pick a rule that has a `verdict` and whose `paths` match the files that you want judged. List the classifier under that rule's `advisory`. There it runs and is billed, but it decides nothing, so your approval requirements stay as they are.

Open pull requests that change those files and read the classifier's answers. Let a rule depend on it only once you trust them. Claude Approvals is in public beta for organizations on Team and Enterprise plans.